**Signs that a Claude task should be split into steps**

Several signals suggest that a single prompt to the Claude API is the wrong shape for a job. The assignment may be complex and carry many requirements, or Claude may keep ignoring certain constraints in a lengthy prompt. The application may have to validate or process a result before moving on, or the developer may want every exchange to remain focused and manageable. Each of these points toward a chaining workflow, in which the work is divided into smaller subtasks that run in sequence.